Ten models accept a mid-conversation effort change (per-message effort, in beta for the Messages API) on the Claude API: Claude Haiku 5.5, Sonnet 5.5, Sonnet 5.6, Opus 5, Opus 5.5, Opus 5.6, Mythos 5.1, Mythos 5.2, Fable 5.1 and Fable 5.2. An application moved to another platform keeps all ten if the destination is Claude Models on Google Cloud, whether Anthropic managed or Google managed, or Microsoft Foundry (hosted on Anthropic). Microsoft Foundry (hosted on Azure) is a separate listing with fewer models.